An office manager keeps her working documents on her own computer and does not write code. She would like an AI system to work with those files and carry a task through by itself, and she wonders whether such a tool exists for someone in a job like hers.

Anthropic's Claude Cowork is described for this kind of work. The user gives Claude access to their local files and lets it complete tasks autonomously. Anthropic presents Cowork as offering agentic capabilities, meaning Claude acts to finish tasks, for non-technical knowledge work. At Jamf, a software company that Anthropic interviewed, software engineer Nick Benyo said people across the organization used Cowork for data blending, analysis and dashboard building, and that engineers were not the ones driving the broadest adoption.